Collecting the IDs of every file in a Claude Managed Agents session (beta) takes a single loop in Go, since the Anthropic Go SDK offers an auto-paginating iterator. The request needs two settings: the session ID as the scope and the managed agents beta constant. The error is read after iteration finishes. The method that starts it all is `client.Beta.Files.ListAutoPaging`.

```go
var ids []string
files := client.Beta.Files.ListAutoPaging(ctx, anthropic.BetaFileListParams{
    ScopeID: anthropic.String(session.ID),
    Betas:   []anthropic.AnthropicBeta{anthropic.AnthropicBetaManagedAgents2026_04_01},
})
for files.Next() {
    ids = append(ids, files.Current().ID)
}
if err := files.Err(); err != nil {
    panic(err)
}
fmt.Println(ids)
```